**Q: Can our proxy just demand the token header on every single request to the Claude apps gateway? That seems simplest.**

No. If the proxy requires the header that Claude Code's `customHeadersHelper` script prints (Claude Code v2.1.341 or later), it still has to accept two groups of requests without it, so that browser sign-in and telemetry keep working:

* The browser's sign-in requests to `/device`, `/device/deny`, and `/oauth/callback`
* Telemetry exports to `/v1/metrics`, `/v1/logs`, and `/v1/traces`

Configure those six paths as exemptions on the proxy in front of the Claude apps gateway. If the proxy rejects a request when you test with `/login` and a prompt, these exempt paths are one of the things to check.